Diego maintains an internal tool that uploads files and lists available Claude models. He has written a wrapper that times every such call, assuming that tracing covers only message requests.

The Anthropic SDK's OpenTelemetry spans make the wrapper unnecessary. Every SDK method that sends a request, and that has no dedicated entry in the OpenTelemetry span reference, emits a span named in the pattern `anthropic.<resources>.<method>`. Listing models gives `anthropic.models.list`, and uploading a file gives `anthropic.files.upload`.

Such a span comes from the SDK, has the kind `CLIENT`, and has no children, so Diego should not expect an API span beneath it. Its parent is the span that is current in his application when it calls the method. If no span is current at that moment, the span has no parent. To group an upload with the rest of an import job, he calls the method while the job's span is current.